Checking that Zoom will issue a token for S2S (server-to-server) credentials takes a single curl call and three environment variables: `ZOOM_CLIENT_ID`, `ZOOM_CLIENT_SECRET` and `ZOOM_ACCOUNT_ID`.

```bash
curl -X POST "https://zoom.us/oauth/token" \
  -H "Authorization: Basic $(printf '%s:%s' "$ZOOM_CLIENT_ID" "$ZOOM_CLIENT_SECRET" | base64)" \
  -H "Content-Type: application/x-www-form-urlencoded" \
  -d "grant_type=account_credentials&account_id=$ZOOM_ACCOUNT_ID"
```

The first two become a base64 Basic credential, while the account ID travels in the body beside `grant_type=account_credentials`, sent as `application/x-www-form-urlencoded`. This command is labelled "Validate S2S token request" in the WebSockets runbook of the partner-built Zoom plugin for Claude.